During a rollout of Claude Desktop 4.16336.0, some devices still run versions that read an older key rather than `deploymentMode`. This matters for an MDM profile that newly sets `3p`, and for one that newly sets `1p` with no connection. Until the last device has updated, such a profile also needs `disableDeploymentModeChooser` set to `true`, repeated in the server's response wherever a bootstrap server is used. A file exported from the in-app configuration window may lack that setting, in which case it has to be added to the file.